A movement of under 1% counts as flat in a Business Pulse report and is marked ▬, while rises take ▲ and falls take ▼. No arrow is meant to stand alone: Claude is instructed to put the amount of change right after it, separated by a space. A rise of two thousand US dollars is therefore written `▲ USD 2k` and never `▲USD 2k`. These conventions belong to the output template of the business-pulse skill in Anthropic's Small Business plugin.